A wedding planner on Claude Pro keeps a paper note that says which chat belongs to which couple, because the titles in her browser don't tell her. Renaming the conversations would make the note unnecessary.

On the web version of Claude (claude.ai), as used with consumer plans like Claude Free and Claude Pro, she can rename or delete a single conversation this way:

1. Find the conversation in the left sidebar. For an older one, go to recent chats at claude.ai/recents, which shows the full chat history.
2. Hover over the conversation and click the "⋮" button on its right side.
3. Select "Rename" or "Delete."

"Rename" lets her label a chat with the couple's names. For a wedding that is over, she selects "Delete" and then clicks "Delete" again in the confirmation prompt, a second click that deleting requires.